**Sign out everywhere**

**Sign out everywhere** is an action in each member's row menu on the Users page of Claude for Government. Choosing it ends all of that member's sessions. The action was added in release 2026.09.16.1, and the Compliance API records each use of it under the name `user.sessions_revoked`.